**Do I have to design a folder system before asking Claude in Chrome to tidy my Google Drive? I honestly have no idea what it should look like, though there are a couple of folders I don't want touched.**

You can go either way. With Claude in Chrome, the browser extension, you may describe the organization you want, or you may let Claude work out a structure from the files it finds in Google Drive. Whichever you pick, put your fixed preferences in the prompt: name any folders that should be preserved, and state a naming convention if you have one. In your case, something like this works: "Propose a folder structure based on what's in my Drive, but keep my Taxes and Family folders as they are."